# How to turn off Claude Approvals in the right order

Claude Approvals is a check on GitHub pull requests that reports who still has to approve. You can turn it off for one repository, for a GitHub organization, or for your whole Claude organization. The same four steps apply at each scope, and three of them happen in GitHub's own settings and pull requests.

**1. Check how GitHub treats stale approvals.** Wherever GitHub requires approvals, turn on **Dismiss stale pull request approvals when new commits are pushed**. An enforced Approvals policy can let Claude approve a pull request. Without this setting, GitHub can keep counting Claude's approving review after someone pushes new commits, and it can go on counting it until you dismiss the review in step 4.

**2. Stop requiring the check.** In GitHub, go through each branch protection rule and each ruleset, and remove **Claude Approvals** from its required checks. Do this while Approvals is still on.

**3. Turn Approvals off.** Pick the method for your scope. Deleting the policy files from the default branch works for one repository, as long as you also exclude that repository from the organization policy if you have one. The **Organization settings > Claude Ship** page handles a GitHub organization or the whole Claude organization, and it takes an Owner role or the Claude Ship Admin permission.

**4. Dismiss Claude's reviews.** Find the open pull requests that Claude approved and dismiss Claude's review on each one in GitHub. Approving reviews left on open pull requests can otherwise continue to count.